Why would a freshly merged `agents/triage.md` never turn into a Claude API agent even though the CI apply step ran? Check whether the step calls the `ant` CLI as a bare `ant apply --yes`. In that form the command reconciles only what the `claude-lock.json` lockfile already tracks, and a file that has never been applied is not tracked yet, so it gets skipped. The post-merge job on the default branch has to name the project directory:

```bash
ant apply --yes    # skips newly added resource files
ant apply --yes .  # use this in CI
```